How to architect a multi-agent system, how to design and size the tools it uses, and how to evaluate whether it is effective were the three topics of a Code with Claude session on agentic analytics. The system under discussion was the one Omni built, tailored for and powered by Claude models. The presenter was Omni's cofounder and CTO, Chris Merrick, who showed how his company approaches each of these questions.